# Flash cards: Claude Haiku 5.5 facts to recall

**Card 1.** *What kind of workload is Claude Haiku 5.5 built for?*
High-volume, latency-sensitive work. Routing, extraction, classification and subagent tasks are examples.

**Card 2.** *How do its size limits compare with Claude Haiku 4.5?*
Context goes from 200k tokens to 1M, and maximum output from 64k tokens to 128k. Long context pricing bills long prompts at higher prices.

**Card 3.** *Name the new items relative to Claude Haiku 4.5, and say which forces a client change.*
They are the browser use tool, the larger context window and output limit, adaptive thinking with the `effort` parameter, and safety classifiers that can decline a request. Only the classifiers force a client change; `effort` is optional.

**Card 4.** *A 900-token prompt sets `cache_control`. Which model caches it?*
Claude Haiku 5.5 does, since its minimum cacheable length is 512 tokens. Claude Haiku 4.5 does not, since its minimum is 4,096. The code stays the same.

**Card 5.** *Which computer use identifier fails, and what replaces it?*
`computer_20250124` returns an error on Claude Haiku 5.5. Use `computer_toolset_20260801`. Amazon Bedrock users have `computer_20251124` as a further choice.

**Card 6.** *Can a stored conversation be replayed through any account?*
No. Thinking blocks from Claude Haiku 5.5 work in the account that produced them or in a linked account, so send each stored conversation through its producing account.